With 30 seconds left on a cached federated access token, the Anthropic SDK no longer treats that token as safe for Claude API calls. It needs a successful new exchange of an identity provider JWT at this stage, and if the attempt fails, the outcome is an error instead of a fallback to the cache. In Workload Identity Federation, this checkpoint at expiry minus 30 seconds is the mandatory refresh.